**Incident review: test traffic that never reached Google Cloud**

*Summary.* An engineer spent an afternoon running `ant`, Anthropic's command-line tool, believing it was calling Claude Models on Google Cloud (Anthropic managed). It wasn't. Three independent problems were found on the workstation.

*Finding 1: an old binary.* The installed `ant` predated 1.39.0. Versions before 1.39.0 ignore this platform's settings altogether and may send requests to the Claude API. The remedy was the latest release, meaning 1.43.0 or later. The team also noted that `ant apply` carries a version requirement of its own, which has to be checked separately.

*Finding 2: nothing selected the platform.* The only related variable in the shell was `GOOGLE_CLOUD_PROJECT`, and by itself it does not move `ant` to this platform. The CLI switches when the project, workspace ID or location is given through an `ANTHROPIC_GOOGLE_CLOUD_*` variable or a flag such as `--google-cloud-project` or `--google-cloud-workspace-id`.

*Finding 3: federation variables from earlier work.* The shell profile exported variables for Anthropic's Workload Identity Federation. Each one outranks the Google Cloud settings, so an upgraded and correctly configured `ant` would still have been overridden.

*Corrective steps.*

```bash
unset ANTHROPIC_FEDERATION_RULE_ID ANTHROPIC_ORGANIZATION_ID \
      ANTHROPIC_SERVICE_ACCOUNT_ID ANTHROPIC_IDENTITY_TOKEN \
      ANTHROPIC_IDENTITY_TOKEN_FILE
export ANTHROPIC_GOOGLE_CLOUD_PROJECT=eval-sandbox
export ANTHROPIC_GOOGLE_CLOUD_WORKSPACE_ID=wrkspc_...
gcloud auth application-default login
ant auth status
```

*A wrong turn during the fix.* The engineer first tried `ant auth login`, which doesn't apply here. Sign-in goes through `gcloud auth application-default login`.

*Follow-up.* Test sessions on this platform now begin with `ant auth status`, and work starts only when `Google Cloud` is the active credential.